Adaeze maintains a sprawling monorepo and has been feeding it to her coding assistant a few files at a time, keeping notes so that nothing gets lost between sessions. With Claude Code on a paid plan (Pro, Max, Ultra, Team or Enterprise), she has far more room. The context window, the tokens a model can hold during a session, is 1M tokens in Claude Code for Claude Fable 5.2, Claude Fable 5.1, Claude Fable 5, Claude Opus 5.5, Claude Opus 5, Claude Opus 4.8, Claude Opus 4.7, Claude Sonnet 5.5, Claude Sonnet 5 and Claude Haiku 5.5. Claude Fable 5, Claude Opus 4.8 and Claude Opus 4.7 get more space here than in chat, where they have 500K. Claude Opus 4.6 and Claude Sonnet 4.6 also reach 1M tokens in Claude Code, but only by selecting their `[1m]` variants, with usage credit conditions attached.